`sandbox.network.allowManagedDomainsOnly` and `sandbox.filesystem.allowManagedReadPathsOnly` are two sandbox locks in Claude Code managed settings. A `true` in any admin source (remote settings, an MDM or OS-level policy, or a managed settings file) turns the lock on, even if Claude Code did not select that source. With the network lock on, Claude Code unions `sandbox.network.allowedDomains` and `WebFetch(domain:...)` allow rules across every admin source. With the filesystem lock on, it unions `sandbox.filesystem.allowRead` the same way.

```json
{
  "sandbox": {
    "network": { "allowManagedDomainsOnly": true }
  }
}
```